To keep checks stable across refactors, the Verifiable React sample in Anthropic's anthropics/cwc-workshops repository has its verifiers and agents observe the DOM instead of React internals. Free rewriting of a component's internals is allowed on one condition: the published contract must still hold. The todo app component, for example, identifies itself with `data-verify-unit="TodoApp"` and reports its state through `data-verify-total`, `data-verify-done`, `data-verify-active` and `data-verify-filter`. All components emit attributes from this `data-verify-*` family, for which the project supplies `src/verify/core/contract.ts` and a `verifyAttrs()` helper.